Between workshops, a coding instructor wipes a folder on her laptop so that Claude Code stops carrying its saved notes into the next live demo. She would prefer that it never wrote those notes.

That folder is the auto memory directory, and the Claude Code setting `autoMemoryEnabled` controls its use. The key is a Boolean that defaults to `true` and can go in any settings file: user, project, local or managed. With the value `false`, Claude neither reads from the auto memory directory nor writes to it.

```json
{
  "autoMemoryEnabled": false
}
```

She can also skip editing JSON. Running `/memory` during a session lets her toggle auto memory, and the toggle writes this key to her user settings, `~/.claude/settings.json`. The `CLAUDE_CODE_DISABLE_AUTO_MEMORY` environment variable takes precedence over the key for one session.